After fixing a single typo in her company-wide message, Hana heard from annoyed editors at the publishing house: the note they had already closed in Claude Desktop on 3P (third-party mode) had come back.

That is how `organizationAnnouncement` (since version 5.1231.0) behaves without an `id`. A closed message is shown again whenever its `title` or `body` changes. The optional `id` string changes the rule: once it is set, people who closed the message see it again only when the `id` changes.

```json
{
  "organizationAnnouncement": {
    "id": "style-guide-1",
    "title": "New style guide",
    "body": "Use the updated guide for spring titles."
  }
}
```

Hana can now correct wording without disturbing anyone who closed it. When she has news that everyone should see again, she changes the `id` to a new value, such as `style-guide-2`.